Before Claude can model in a live Autodesk Fusion session, a user needs Claude Desktop installed and set up with the correct port, a copy of Fusion that is installed and running locally, and the MCP server enabled within Fusion itself. These are the three requirements that the Autodesk Fusion plugin listing in the Claude marketplace gives for the Fusion MCP server.